`scvi.model.PEAKVI.setup_anndata` registers an scATAC-seq AnnData object before a PeakVI model is created. In the PeakVI reference of the scvi-tools skill, part of Anthropic's Bio-Research plugin, it receives the data and a `batch_key` naming the batch column. That argument is optional and is omitted when there is a single batch. With multiple samples, a batch column is added first, for example from `sample_id` or another appropriate column.

```python
adata.obs['batch'] = adata.obs['sample_id']  # Or appropriate column

scvi.model.PEAKVI.setup_anndata(
    adata,
    batch_key="batch"  # Optional, omit for single batch
)
```